Spend commitments with Google Cloud can be met in part by usage of Claude Models on Google Cloud (Anthropic managed), the offering in which Anthropic runs the Claude API and customers reach it through a Google Cloud project. Because the offering bills through Google Cloud Marketplace, its usage is treated like any other Marketplace purchase: it counts toward the commitment in the same way those purchases do. This applies only to customers that hold such a commitment.